# Code review: hook registration in a Python Agent SDK project

A pull request added two hooks, which are callbacks that the Python Agent SDK runs on Claude Code events. The author wanted one hook to log all tool calls and another to defer its execution for up to 30 seconds.

```python
async def log_tool_use(input_data, tool_use_id, context):
    print(f"Tool used: {input_data.get('tool_name')}")
    return {}

async def deferred_hook(input_data, tool_use_id, context):
    return {"async": True, "asyncTimeout": 30}

options = ClaudeAgentOptions(
    hooks={
        "PreToolUse": [HookMatcher(matcher="Bash", hooks=[log_tool_use])],
        "PostToolUse": [HookMatcher(hooks=[deferred_hook])],
    }
)
```

**The overall shape is right.** `hooks` is a dict keyed by event name, each value is a list of `HookMatcher`, and the finished `options` go to `query(prompt=..., options=options)`.

**The logger is scoped too narrowly.** With `matcher="Bash"` it runs on Bash tool calls, which is less than the author intended. A `HookMatcher` that has no matcher matches every tool, so write `HookMatcher(hooks=[log_tool_use])`.

**The deferral key is misspelled.** The return type that defers hook execution is `AsyncHookJSONOutput`, a `TypedDict` whose required key is `async_: Literal[True]`. Python code has to use the trailing underscore. The SDK turns `async_` into `async` on the way to the CLI.

**The deferral timeout is in the wrong unit.** The optional `asyncTimeout` integer counts milliseconds, so `30` is far shorter than planned:

```python
return {"async_": True, "asyncTimeout": 30000}
```

**Two timeouts are easy to confuse.** On `HookMatcher`, `timeout=120` means two minutes. Neither matcher in this change sets it, which is valid: each one gets the per-event default timeout.